To tell a Claude Managed Agents agent that an MCP server exists at `https://api.githubcopilot.com/mcp/`, a Go program pairs that address with a short label such as `github`. The label goes in `Name` and the address in `URL`, both on an `anthropic.BetaManagedAgentsURLMCPServerParams` value. Such values are collected in a slice:

```go
MCPServers: []anthropic.BetaManagedAgentsURLMCPServerParams{{
    Name: "github",
    URL:  "https://api.githubcopilot.com/mcp/",
}},
```

That slice fills the `MCPServers` field of `anthropic.BetaAgentNewParams`, the argument that `client.Beta.Agents.New` takes when the Go SDK's beta namespace creates the agent.